**Q: In my Claude Code mod, changed text from `prompt.section` used to show up on the next turn. After upgrading, Claude seems stuck on the old version. Is this a bug?**

No, the behavior changed. From v2.1.299 until v2.1.321, a running conversation got the changed text on the next turn. From v2.1.321, if your `prompt.section` or `tool.describe` hook omits `breakPromptCache: true`, Claude keeps reading the text saved with the conversation, for a section or for a tool loaded upfront, until a new conversation or a compaction.

To send the change now, call `$.ui.invalidate('prompt.section')` or `$.ui.invalidate('tool.describe')` and return `{ text, breakPromptCache: true }` or `{ description, breakPromptCache: true }`. The prompt cache restarts, so that next turn is slower and more expensive.